List Plugin Installation Settings (`GET /v1/organizations/plugins/{plugin_id}/installation_settings`) in the Plugins API accepts two types of credential. The first is an Admin API key that carries either the `read:plugins` scope or the `read:org_audit` scope. The second is a Compliance Access Key with the `read:compliance_org_data` scope, and that scope is accepted only while the Compliance API is enabled. The endpoint lists which members an organization-owned Plugin is for and is available to Claude Enterprise organizations only.